**Showing the MCP Registry that a PyPI package is yours**

Ownership of a PyPI-distributed Model Context Protocol (MCP) server is proven through the README, the text that PyPI turns into the package description. The author places the server's name there, identical to the name in `server.json`, and can tuck it inside an HTML comment to keep it hidden. The MCP Registry, currently in preview, finds it by the `mcp-name:` prefix. Keeping the token inside the comment or on its own line avoids trailing characters that would break the match.

```markdown
<!-- mcp-name: io.github.username/database-query-mcp -->
```